`default_inference_geo` is the workspace setting that decides where a Claude Managed Agents (beta) agent's model requests run when the agent leaves `inference_geo` out of its `model` config. The lookup happens per request, at the moment that request is served. As a result, changing the workspace default later also affects sessions that are already running from unpinned agents. An agent that sets `inference_geo` has its geography fixed on the agent instead.